A customer might report being asked to sign in although their browser already has an active Claude session. Support teams can treat that as a known case: a signed-in person can be asked to sign in once more during approval. The request comes from Anthropic's page on `auth.claude.com`, the approval page for Linked billing. That feature, in beta on the Claude API, lets the customer's Claude organization pay for an app's usage.